**Q: I organize in a different industry, and someone told me groups outside domestic work have asked NDWA about copying the Ask Aya approach. True?**

Yes, by NDWA's account. Alistair Stephenson, Chief Strategy and Impact Officer of the National Domestic Workers Alliance (NDWA), said in a Q&A with Anthropic that other industries and workforce communities were already approaching the organization for help replicating the model for their own workers. Stephenson also said Ask Aya was increasingly being recognized as a pilot for what's possible when AI is built to serve working people. Ask Aya is an AI support tool built on Claude and governed by the domestic workers it serves.